**Q: We turned on bot protection a while back, and now I can't log in to publish our MCP server with `mcp-publisher login http`. The auth file loads perfectly in my browser. Could those be related?**

Very likely. The official MCP Registry (in preview) fetches `/.well-known/mcp-registry-auth` with a plain HTTPS request from cloud infrastructure, not with a browser. A web application firewall (WAF), bot-management, or "under attack" rule that challenges or blocks non-browser clients is one of the usual reasons HTTP verification fails. The fix has three steps:

1. Allow plain HTTPS clients through for `/.well-known/mcp-registry-auth`.
2. Serve that path without redirects.
3. Retry `mcp-publisher login http`.